A retailer has opened a second location whose buyers phone overseas suppliers, and the network administrator wants that one location's dialing destinations and exceptions managed from a script. She needs the permissions for that level.

Site-level Zoom Phone outbound calling has four scopes in the Zoom plugin's granular OAuth scopes reference, kept in anthropics/knowledge-work-plugins. In their `:admin` form they are:

```
phone:read:site_outbound_calling_rule:admin
phone:write:site_outbound_calling_rule:admin
phone:update:site_outbound_calling_rule:admin
phone:delete:site_outbound_calling_rule:admin
```

Each is also listed with `:master` in place of `:admin`. The read scope gets the site's outbound calling countries and regions and lists its exception rules. The write scope adds a site level exception rule, and the delete scope deletes one. The update scope changes either the site's countries or regions or an existing exception rule. All four share the resource name `site_outbound_calling_rule`.